Organization settings > Capabilities is where the Owners and Primary Owners of a Team or Enterprise organization enable Claude to click and type in desktop apps that users approve. Until one of them turns it on, the capability stays off, since that is its default state. Anthropic's changelog entry of December 4, 2026 calls this beta feature computer use in Claude Code.